**Diagnosing an agent shaped like an org chart**

Companies often want one agent that unites multiple products and capabilities in a single customer interface. Typically a separate team owns each capability, so each team builds its own agent and a central platform team adds an orchestrator on top. The structure may be orchestrator-subagent, where a coordinator directs agents with their own context windows, or a single agent with specific agents exposed as MCP tools. Anthropic's article "Building agents: When to fold subagents into your main agent loop" (October 22, 2026) says enterprises too often give each team or problem type a subagent, so the architecture copies the org chart. It calls this Conway's law at work and lists five failure modes.

1. **Context management.** Someone must decide what context passes between agents, and details often get lost in the back and forth.
2. **Subagent sprawl.** Companies end up with hundreds of overlapping subagents, with no enforced standards and no specific owner.
3. **The Frankenprompt.** Every team adds a sentence to the system prompt, leaving conflicting rules and no consistent voice.
4. **Unvetted, overly localized evals.** Each team's evals are overly optimized for its subtask, nobody owns or maintains the whole set, and leadership decides on watered-down scores.
5. **Latency.** One customer's evaluation found a single agent loop ran roughly 2x faster than its multi-agent harness.

Anthropic also cited a company whose customer-facing agent held a dozen specialist subagents, which made a consistent on-brand experience hard to maintain and added latency that hurt users' experience.

On ownership, Anthropic advises that one central team own end-to-end quality and the system prompt, vetting every new tool and eval before it ships. Keeping that team small speeds iteration and lowers coordination cost. The single-loop design also demands a carefully managed system prompt, skill and tool descriptions that trigger at the right times, and deliberate handling of context windows, memory, and note-taking.